Two symptoms that look unrelated share a cause when setting up a customer-managed encryption key (CMEK) for Claude. In one, an organization on legacy zero data retention (Legacy ZDR) has its attach refused. In the other, the workspace offers no **Encryption key** setting at all. Both happen because the workspace doesn't retain data, which a CMEK key requires. The same change fixes them: select **Standard data retention** for the workspace first.